Discover is one of the four key features that the MuleSoft plugin listing in the Claude marketplace names for the MuleSoft MCP server, alongside Scan, Govern and Monitor. According to the listing, Discover lets users search and browse four kinds of assets in one place: APIs, agents, MCP (Model Context Protocol) servers and LLMs (large language models).